**`/remove @Claude` in a channel shared across Grid workspaces**

`/remove @Claude` takes Claude Tag out of the one Slack channel where it is run. It is the control for a single channel shared across workspaces in an Enterprise Grid, where a channel's enable switch or a blocked channel pattern can't be relied on to stop Claude for everyone. The removal is reversible, since a member can add Claude back.

```
/remove @Claude
```